Connector figures can shift on December 14, 2026 with no change in use, if your organization runs Cowork sessions in the cloud on Anthropic-managed environments. Before then, the Claude Enterprise Analytics API leaves out most cloud connector use from several numbers, so someone may have connector calls yet zero distinct connectors that day. Earlier dates stay as reported, which makes before-and-after totals incomparable. The fields that can climb are `distinct_connectors_used_count` in user activity, plus `distinct_user_count` and `unclassified_call_count` in connector usage. Because some calls become unclassified, `read_call_count` and `write_call_count` can decline.